The head writer for a haunted-house attraction has tested several Claude models on spooky scripts and has firm opinions on which should step in when the first one declines. She also dislikes a brainstorming chat that bounces between models. Her developer calls the Messages API through the Python SDK.

Both wishes are reasons to choose client-side fallback, beta SDK middleware that resends a refused request to the next model in a list. The developer writes that list, for example `BetaRefusalFallbackMiddleware([{"model": "claude-opus-4-8"}])`, and adds it to the client's `middleware`. To hold each chat on the model that answered, he creates one `BetaFallbackState()` per conversation and wraps every request in `with state:`.

There is a trade-off to weigh. Server-side fallback, where the API does the retry, needs one request instead of two, and is the better option when available.